**`byo_carrier_number` and `site_number` scopes**

`phone:write:byo_carrier_number` is the Zoom Phone granular OAuth scope for the Add BYOC phone numbers endpoint, and `phone:update:site_number` is the scope for Update a site's unassigned phone numbers. Both sit in the Phone Numbers table of `granular-scopes.md`, the OAuth reference shipped with the Zoom plugin in Anthropic's knowledge-work-plugins repository, and both are listed in `:admin` and `:master` variants.

```
phone:write:byo_carrier_number:admin
phone:write:byo_carrier_number:master
phone:update:site_number:admin
phone:update:site_number:master
```